**Extra warnings in the Claude Code computer use approval prompt**

The approval prompt for computer use in the Claude Code CLI (macOS 14 or later; public beta on Team and Enterprise) appears when Claude first needs an app in a session. Apps with broad reach carry an extra warning that explains what approval grants:

| App | Warning |
| :- | :- |
| Terminal, iTerm, VS Code, Warp, and other terminals and IDEs | Can run commands on your computer |
| Finder | Can open, change, or delete any file, and run apps and scripts |
| System Settings | Can change system settings |